**How Claude Code matches existing test conventions**

Claude Code can generate tests that follow a project's existing patterns and conventions. To do this it examines the test files already present and matches their style, their frameworks and their assertion patterns. Your part is to be specific about the behavior you want verified when you ask for tests, for example by naming what a notification service should do.